**Briefing: Macrobond Assist, Its Claims and Its Tools**

**What it is.** Macrobond Assist is a plugin that can be added to Claude from the Claude marketplace. Its address there is claude.com/marketplace/plugins/macrobond-ai-datafeed-mcp.

**What it reaches.** The listing puts the data coverage at 290M+ licensed macroeconomic time series, a time series being one measure tracked across successive periods. It names three uses for the connection from within AI workflows: discovering data, retrieving it and analyzing it.

**How the listing positions it.** "Spend your time on the analysis, not on finding the data" is the tagline. The listing also calls Macrobond Assist private by design, grounded in trusted macro intelligence, and ready for institutional AI deployments. Those three descriptions are claims made by the listing itself.

**Which tools it supplies.** A tool is a named function that a plugin makes available to Claude, and Macrobond Assist provides 12. Sorted by the verb that begins each name, they fall into five groups:

| Prefix | Count | Tools |
|---|---|---|
| `fetch_` | 6 | `fetch_all_vintages`, `fetch_entities`, `fetch_nth_release`, `fetch_observation_history`, `fetch_series`, `fetch_vintage_series` |
| `get_` | 3 | `get_attribute_information`, `get_instructions`, `get_revision_info` |
| `list_` | 1 | `list_attribute_values` |
| `search_` | 1 | `search_entities` |
| `suggest_` | 1 | `suggest_search_phrase` |

Half of the Macrobond Assist tools therefore start with `fetch_`, a quarter start with `get_`, and the remaining three each have a prefix of their own.